**What's the bare minimum I need in a Claude Code plugin marketplace file?**

I'm setting up my first marketplace for our team's Claude Code plugins. Which keys are mandatory? And if one plugin's entry is broken, does everyone lose the whole catalog?

**Answer:** `marketplace.json`, saved at `.claude-plugin/marketplace.json`, has three required top-level keys. `name` is a string identifying the marketplace. `owner` is an object describing the maintainer, in which `name` is required while `email` and `url` are optional. `plugins` is an array holding one entry per plugin.

```json
{
  "name": "my-marketplace",
  "owner": { "name": "Platform Team" },
  "plugins": []
}
```

You add your entries inside `plugins`. A broken entry won't take the catalog down: Claude Code validates each entry on its own, so one invalid entry doesn't fail the marketplace.